The content-strategy skill in Anthropic's Small Business plugin warns that generic seasonal benchmarks can steer a business wrong. "Retail peaks in November" is true for many businesses but not for all of them. By the skill's examples, a tax prep service peaks in March and pool companies peak May–August, so Q4 retail benchmarks don't apply to them. Claude is told to always check the assumption with the user by asking, "Does this seasonality match your reality?"